**Does Microsoft Purview only cover Copilot?**

*My understanding is that Purview sees Copilot and Microsoft's own AI tools, so Claude would be a blind spot. Right?*

No, Purview covers Claude too. Microsoft Purview integrates with the Claude Compliance API, through which security platforms monitor Claude activity. It surfaces insights from the Claude activity feed and chat conversations for use in Purview Data Security Posture Management and Audit, with centralized visibility of activities across Claude Enterprise and Claude Platform. Claude Enterprise users get the same visibility that Purview provides for Copilot and the broader Microsoft AI ecosystem.

One limit applies to Claude Platform: the Compliance API exposes activity feed events there, but not conversation content such as prompts and model responses.